**What's the `sesrsc_` ID for in Claude Managed Agents, and do I need to hang on to it?**

An ID like `sesrsc_01ABC...` identifies a session resource, meaning an item such as a file attached to a Claude Managed Agents session (beta). It is the ID you supply to remove a file from that session. You receive it when the resource is added and again whenever you list the session's resources, so a lost one can be looked up.

The HTTP call is `DELETE /v1/sessions/{session_id}/resources/{resource_id}`. In Python, the resource ID comes first and the session ID is a keyword argument:

```python
resource = client.beta.sessions.resources.add(
    session.id,
    type="file",
    file_id=file.id,
)

client.beta.sessions.resources.delete(resource.id, session_id=session.id)
```